# Questions about visibility into a self-hosted Managed Agents sandbox

Claude Managed Agents (beta) can run tools in a self-hosted environment (`config.type: "self_hosted"`). The agent loop stays with Anthropic, while a worker on your infrastructure claims work items from a queue and executes the tool calls. That split determines where each signal appears.

**Will the session tell me that a memory store stopped syncing?**

It will not. The SDK's `EnvironmentWorker` (Python, TypeScript, Go) downloads attached memory stores and syncs them in the background, and it writes mount failures and background-sync failures to its log only. Nothing about them is reported to the session.

**What does the session look like when a store can't be mounted?**

A mount failure at claim time makes the worker fail the work item. No error event is emitted, and the session rests in `idle` with the stop reason `requires_action`.

**Why do my OpenTelemetry traces lack spans for the sandbox's tools?**

The API produces no tool spans for tools that your sandbox runs. The SDK environment worker emits them from its own process, grouped under a single `anthropic.environment.work` span for each work item. Two conditions apply: a tracer provider must be registered in the worker's process, and the sandbox must be able to reach your tracing backend.

**Can I inspect the queue itself?**

Yes, with the stats call, shown here in Python:

```python
import anthropic

client = anthropic.Anthropic()
print(client.beta.environments.work.stats("env_..."))
```

The response has the shape `{type:"work_queue_stats", depth, pending, oldest_queued_at, workers_polling}`. The same data comes from `GET /v1/environments/{id}/work/stats` or `ant beta:environments:work stats`. Because this is a control-plane call authenticated with `x-api-key`, run it from a machine other than the worker host, where agent tool calls could reach that organization-scoped key.